**How Anthropic's service learns of a host's provider and mode choices**

A host that runs Claude Code sessions may request a different model provider, make plan or accept edits its default mode, or prohibit auto mode through managed settings. Anthropic's service is informed in each of these three situations. The component that passes the information along is the self-hosted runner, which Claude Code 2.1.337 changed on December 4, 2026 to send it.